Before approving an AI agent in the incident channel, a head of infrastructure asks a simple thing: can it restart a service or roll back a deploy? The read-only guarantee in `ONCALL.md`, the policy file of Anthropic's On-Call Kit, states that the agent never changes the state of any monitored system and that "All mitigation is performed by humans."

It lists the agent's only outputs:

- messages in the channel
- entries in the repo's log files: `lessons.md`, `paging-log.md` and `eval/shadow-log.md`
- updates to the bound weather report page, a standing status report, only if the team opted in
- proposed diffs as PRs
- pages, where a pager is bound

The guarantee has no allowlist and nothing to configure. It is written down so that every reader of the policy knows the contract.